**Do I need to rewrite my upload helper to use the beta namespace?**

*I thought anything touching Claude Managed Agents had to go through `client.beta.*`. My shared TypeScript helper uploads and downloads on `client.files`.*

Leave the helper as it is. Uploading and downloading files for Managed Agents works on `client.files` as well as on `client.beta.files`.

The call that does use the `beta` namespace is the list filtered by `scope_id`, which returns the files of a single session. It sits there for one reason: that filter requires the `managed-agents-2026-04-01` beta header, and the `beta` files namespace lets you pass it. The namespace doesn't add the header for you, so include it:

```ts
client.beta.files.list({
  scope_id: session.id,
  betas: ["managed-agents-2026-04-01"],
})
```